A side chat in the Claude Code desktop app is a conversation branched off the main thread, meant for asking a question in the middle of a task. It opens with ⌘ + ; or Ctrl + ;. Context flows in one direction only: the side chat pulls context from the main thread but does not add anything back to it. Anthropic designed it that way to avoid misdirecting the task in progress.